**Comparison: fields and operators in hookify rules**

Hookify, a plugin in Anthropic's claude-plugins-official repository, turns markdown rule files into Claude Code hooks. A rule's `event` value sets when it runs, and the event type determines which fields a condition can inspect.

| Event | Field | What it holds |
|---|---|---|
| `bash` | `command` | The bash command string |
| `file` | `file_path` | Path to the file being edited |
| `file` | `new_text` | New content being added (Edit, Write) |
| `file` | `old_text` | Old content being replaced (Edit only) |
| `file` | `content` | File content (Write only) |
| `prompt` | `user_prompt` | The user's submitted prompt text |

For stop events, the hookify README's field reference says to use general matching on session state.

File events have the widest choice, and their fields differ by tool. `new_text` covers both Edit and Write, whereas `old_text` belongs to Edit alone and `content` to Write alone.

An operator decides how the field is compared with the condition's pattern. Six are available:

| Operator | Test |
|---|---|
| `regex_match` | The pattern must match (the most common operator) |
| `contains` | The string must contain the pattern |
| `equals` | The string must match exactly |
| `not_contains` | The string must not contain the pattern |
| `starts_with` | The string starts with the pattern |
| `ends_with` | The string ends with the pattern |

Event and pattern choices also bear on speed. A rule can use the event `all`, which triggers on every event, but when a hook seems slow the README advises a specific type such as `bash` or `file` instead. Its other two remedies for slowness are simple patterns that avoid complex regex and a limited number of active rules.